A program manager compares two offers for a stamped part. One has a low piece price and a large one-time charge; the other has a higher piece price and no extra charge. She cannot tell which is cheaper or who keeps the die afterward.

The quote-build skill in Anthropic's Claude for Manufacturing plugin addresses this on its tooling line. Tooling means fixtures or dies. It is often charged separately as NRE, non-recurring engineering, rather than amortized, that is, spread across the quantity. Whether tooling is amortized or charged separately changes the comparison entirely, so the skill has the quote state which treatment applies. It also has the quote state who owns the tooling at the end.